**Q: I've taken plenty of online courses that left me with nothing but notes. Does the AI Fluency for Scientists course on Claude Academy have me make anything I'd keep using?**

Yes, you build three things in AI Fluency for Scientists, which is in beta. The first is a workspace where Claude already knows your research, so you no longer have to explain it each time. The second is an agent that finds the new papers in your field and reports to you every week. The third is a five-task benchmark, a set of your own tasks that shows whether a newly released model is better at your work. Most lessons are exercises done directly in Claude.